Requiring Face ID or Touch ID for an app makes iOS hide that app's widgets, so Claude disappears from Add Widget until the user touches and holds its icon and picks "Don't Require Face ID." Seeing Claude there with no Widgets entry calls for iOS 26.4 or iPadOS 26.4 or later plus a Claude app update. A plan without widgets produces the message "This widget isn't available for this account"; custom widgets in Claude for iOS are a beta for Pro, Max, and Ultra.